On a device running iPadOS, the minimum supported version for Anthropic's Claude app is currently iPadOS 18.0, and newer versions are supported too. The app used there is Claude for iOS, which supports both iPadOS 18.0 and above and iOS 18.0 and above.